Skiers ask a mountain resort's Claude API assistant about lifts, trails and snow reports. The developer has heard that letting Claude script its lookups saves money and wonders whether that comes free.

It does not. Programmatic tool calling, in which Claude writes code that calls your tools inside a code execution container, carries a small fixed overhead: the container has to start and the script has to be generated. The return can be large savings on tool-result tokens and on round trips through the model. Workload shape settles which side wins. A summary of every lift and trail has many calls and plenty of output over which to recover the overhead, while a question about one lift has little.

The feature needs the code execution tool at version `code_execution_20260120` or later and a supporting model such as `claude-sonnet-5-5`. Claude Haiku 4.5 accepts that tool version but lacks the feature.